**Questions and answers: Deepgram and the Claude ecosystem**

*What does Deepgram make, and where is Claude in it?*
Deepgram builds speech models for real-time speech-to-text and text-to-speech, plus a Voice Agent API with Claude built in. According to Anthropic's case study, that API combines Deepgram's Nova, Flux and Aura voice models with Claude as the reasoning step: Claude Sonnet on the Advanced tier and Claude Haiku on the Standard tier. End-to-end latency is under about 700ms.

*What does Deepgram see as Claude's differentiator?*
Kris Efland, VP of Engineering, pointed to the system around the model. "The differentiator is the ecosystem with Claude Code, Cowork, MCP, skills, and subagents," he said. MCP is the Model Context Protocol, over which Claude Code connects to systems that Deepgram engineers already work in, from Slack and Asana to GitHub and Grafana.

*Did Deepgram change its own tooling for agents?*
It did. The company open-sourced a terminal API so that agents could drive terminal I/O directly, which adapted the tooling to the agent rather than the reverse. Efland said, "Claude is the only frontier model where the surrounding system is good enough that we've reshaped our own infrastructure around it."

*How elaborate is the everyday configuration?*
It consists of a `CLAUDE.md` file and a few slash commands. An engineer begins in Claude Code's plan mode, iterates until the plan is right, and then lets Claude execute and verify.

*Which models handle internal work?*
Claude Opus takes heavy coding and reasoning, and Claude Haiku covers high-volume automation.